The Revalidata Contracts server, a remote MCP (Model Context Protocol) server that gives an AI agent a contract deadline reader, offers eight tools. Its Claude marketplace listing names them in alphabetical order, and every name begins with the prefix `prism_`:

```
prism_buy_credits
prism_get_account
prism_get_contract
prism_list_contracts
prism_review_contract
prism_send_feedback
prism_unlock_contract
prism_upcoming_deadlines
```

The same word appears in the plugin's address, claude.com/marketplace/plugins/prism-mcp.